A prospect with no sign of current activity is treated as cold but is not ruled out for that reason: it receives 2 out of 10. One step up, a company that recently refreshed its website or brand receives 5, as it is investing but has shown little evidence of need. A 6 goes to a company whose buying cycle lines up with the season, where the timing is right even without a specific trigger. These are the weaker signal ratings in lead-finder, a skill in Anthropic's Small Business plugin.